# Month-end checklist: reporting Claude Enterprise spend to finance

This checklist is for teams that pull spend from the cost and usage endpoints of the Claude Enterprise Analytics API (`usage_report`, `cost_report`, `user_usage_report`, and `user_cost_report` under `/v1/organizations/analytics/`). These endpoints apply to usage-based Enterprise plans and reflect usage credits only on seat-based plans. They are legacy but supported, and new integrations should use the Usage and Cost Analytics API.

- **Wait out the lag.** Usage from the last day of the month typically appears within 4 hours, though it might take up to 24.
- **Record `data_refreshed_at`.** Every cost and usage response carries this timestamp. Anything after it is incomplete, and earlier data might be incomplete too.
- **Set `ending_at` yourself.** Left out, it becomes the current time or 31 days after `starting_at`, whichever comes first. That default can extend beyond `data_refreshed_at`.
- **Label the total as provisional.** Values can be revised, and there is no fixed date on which a month closes.
- **Review product filters.** Chat and Cowork unified, which brings Cowork's features into claude.ai chat, reports most of its activity under the product value `chat_cowork_unified` instead of `chat` or `cowork`. A filtered report omits that usage unless the filter lists it:

```text
products[]=chat&products[]=cowork&products[]=chat_cowork_unified
```

- **Explain shifts between product lines.** Once a person begins using Chat and Cowork unified, their usage leaves the chat and Cowork lines and appears on the unified line. Their usage from earlier days stays where it was. Total token usage and total cost for the organization are unaffected, so a smaller chat line does not by itself mean lower spend.